"The 4 Ds of AI Fluency — Behavioral Indicators" is a Claude Academy tutorial in the "Collaborating with AI" collection. It gives a full list of the AI fluency behaviors cited in the Anthropic Education Report. The tutorial works as a quick reference: it shows what each behavior looks like and pairs the behaviors with specific tactics to try in day-to-day work.